**Q: So I went to archive a single thread in a Managed Agents session on Claude Platform on AWS and got blocked, even though my role has `ArchiveSession` and `DeleteSession`. What am I missing?**

You're missing `UpdateSession`. `ArchiveSession` and `DeleteSession` act on the session itself. Writes to things inside a session, including archiving a thread or deleting a session resource, use the `aws-external-anthropic:UpdateSession` IAM action instead. It covers these routes:

- `POST /v1/sessions/{id}/threads/{id}/archive`
- `POST /v1/sessions/{id}/events`
- `POST /v1/sessions/{id}/resources`
- `POST /v1/sessions/{id}/resources/{id}`
- `DELETE /v1/sessions/{id}/resources/{id}`

The same grant that lets your role archive a thread also lets it post events and change resources. CloudTrail classifies each of these calls as a Data event.